**Q: I've been advising clients for years and I'm wary of automation. How far can a Claude for Financial Advisors skill go on its own with my CRM or with trades?**

The design rules for Anthropic's plugin set two limits. Every write to an external system pauses for advisor approval. A skill may draft a CRM note, a task or a client message, but it must stop and ask before anything leaves the session. On trades, the rule is "No trade recommendations or execution." Skills describe options and surface data, and the advisor decides. These rules come from the contributing guide, which is written for anyone forking or adapting the plugin and applies to any pull request that gets reviewed.